After spending time on her business profile during setup, Keiko, who runs a dog grooming salon, is nervous that changing her colors might wipe something else. The brand-style skill in Anthropic's Small Business plugin limits what a save can touch. Claude first shows what will be stored: Website, Brand colors, Logo and Output preference, plus the Canva brand kit's name and id when the preference is Canva. It then waits for the owner's yes. Only after Keiko agrees does Claude update those fields, and only those, in the `## Business context` block that holds her profile. It uses the exact field names listed in `smb-onboard/reference/onboard-checklist.md`. The skill's instruction is explicit: "Never touch the other fields, and never overwrite silently."